**Choosing a partner driver for the Claude SDK toolsets**

The Anthropic Python and TypeScript SDKs include a browser toolset and a computer toolset, both in beta. The browser toolset lets Claude navigate, read, and interact with webpages. The computer toolset gives Claude screenshots of a desktop plus the mouse and keyboard. In either case you supply a driver, the object that operates the browser or desktop. Four partners publish their own drivers, and the kind of task narrows the choice:

| Your agent works in | Partner drivers |
| --- | --- |
| A web browser | Browser Use, Browserbase (its Stagehand driver), E2B |
| A desktop | Daytona, E2B |
| Both | E2B, which publishes drivers for the two toolsets |

An agent that reads the heading of a webpage can start from Browser Use, Browserbase, or E2B. An agent that has to click through a desktop application can start from Daytona or E2B.

After you pick a browser driver, decide which browser it will run against. A throwaway browser is the one exception to the preparation below. For any other browser, do two things first:

1. **Write a URL policy.** A URL policy is a check that you configure for `navigate`. If you don't write one, the SDK checks no URL at all.
2. **Choose the browser profile with care.** The profile should not be signed in to any account whose data or actions you would be unwilling to hand to Claude.

Both steps belong before the first run on a browser that you intend to keep.